**`prod-inference`: a sample EKS federation rule**

`prod-inference` is an example Workload Identity Federation rule that lets an EKS pod authenticate to the Claude API. Its `match` block tests the Kubernetes `sub` claim through `subject_prefix` and requires the Anthropic audience. Matching tokens map to the service account in `target`.

```json
{
  "name": "prod-inference",
  "issuer_id": "fdis_...",
  "match": {
    "subject_prefix": "system:serviceaccount:inference:inference-worker",
    "audience": "https://api.anthropic.com"
  },
  "target": { "type": "service_account", "service_account_id": "svac_..." },
  "workspace_id": "wrkspc_...",
  "oauth_scope": "workspace:developer",
  "token_lifetime_seconds": 3600
}
```